Message Batches are always paid for by the organization that runs the app, even when that app uses Linked billing. Linked billing, in beta under Claude Platform OAuth, lets a customer's Claude organization pay for Claude API usage in your product, but batches can't charge a linked customer. Send each request in a batch as one that you pay for, with `bill_to` set to `self` or without `billing_policy`, and it's billed to you as usual. An organization that Anthropic has limited to billing customers can't use Message Batches.